An operations analyst, Callum, runs a Claude agent from Java to triage maintenance tickets. To carry knowledge from one run to the next, he pastes a text file of lessons into each new session, and the file is getting unwieldy.

His agent runs on Claude Managed Agents (CMA), so the feature to look at is CMA Memory. The Anthropic Java SDK added the Memory public beta in version 2.27.0 on 2026-04-23. A second step came in version 2.48.0 on 2026-07-02, which added the `agent-memory-2026-07-22` beta header.

Version 2.27.0 is the first with Memory support, and 2.48.0 is the first with that header. Callum should not confuse the dates: the header's name contains 2026-07-22, while the SDK release that added it came out on 2026-07-02. Memory was introduced as a public beta.